Arjun, a university research assistant, wants an automated program to follow his lab's Zoom seminars and capture what is said. Having used the Zoom Meeting SDK to embed meetings in an app before, he plans to build on it again.

The AI Companion Integration guide in the partner-built Zoom plugin (anthropics/knowledge-work-plugins) rules that out. Under its bot restrictions, it states: "Meeting SDK does NOT support bots (use RTMS)". In the guide, the Meeting SDK's job is controlling AI Companion features in embedded meetings, while RTMS is the SDK for streaming live transcripts during meetings.

Arjun switches to RTMS, which means getting RTMS access approval from Zoom and running server infrastructure for WebSocket connections. The guide's example uses `RTMSClient` from `@zoom/rtms`, and the plugin's `rtms` skill holds the full documentation.